**Half of my Claude moderation results have no `explanation` key. Bug?**

Probably not, if you started from Anthropic's example prompts, because both make that field optional and conditional. The yes/no prompt in the Python `moderate_message` function says:

```
"explanation": [Optional. Only include if there is a violation.]
```

The graded prompt in `assess_risk_level`, which scores messages from 0 to 3, says:

```
"explanation": <Optional. Only include if risk level is greater than 0>
```

A clean comment, or one scored 0, is therefore expected to come back without a reason. Both examples read the field with `assessment.get("explanation")`, which tolerates its absence. If you have no use for the reasons at all, remove `explanation` from the requested response format, which reduces output tokens even further.